**How much does model choice really matter to the bill when Claude moderates a very large social feed?**

At high volume it matters a great deal, which is why the size of your data is an important factor in picking a model. Anthropic's estimate for a social media platform with 1 billion posts per month, at 100 characters each, gives these monthly totals:

| Model | Estimated monthly cost |
|---|---|
| Claude Haiku 5.5 | $3,610 USD |
| Claude Opus 5 | $180,500 USD |
| Claude Opus 4.8 | $180,500 USD |

The same workload is estimated at 50 times the cost on either Opus model. When cost is a concern, a smaller model such as Claude Haiku 5.5 is an excellent choice because of its cost-effectiveness. Treat the totals as estimates, since your actual costs might differ.